Before switching a patent-drawing description tool over to Google Cloud billing, its lead developer lists what might need retesting. The tool sends large payloads, streams its answers, and turns on beta features by header.

On Claude Models on Google Cloud (Anthropic managed), most of that list carries over from the Claude API. Request bodies, responses and streaming behave the same, as do the `anthropic-version` and `anthropic-beta` headers.

Payload size is the item to check. Messages requests and Token Counting requests have a lower request size limit here than on the Claude API, so a large request that fit before may be over the limit. The figure is listed under Request size limits in the Claude API overview. Besides size, the changes are the base URL, bearer-token authentication, and the workspace ID moving into the URL.